**What repeated policy violations can lead to in Claude**

A Claude user who violates Anthropic's policies repeatedly may be placed under more sensitive screening for a time. During that time, the detection models that flag potentially harmful content operate at increased sensitivity. Once the user has gone through a period of few or no violations, Anthropic lifts the control. Mistakes remain possible in both directions, as false positives or false negatives. Anthropic's name for this temporary control is enhanced safety filters.